# Decision guide: `CLAUDE_CODE_PROCESS_WRAPPER` or `processWrapper`?

Claude Code accepts a corporate launcher, the executable it runs in front of processes started from its own binary, in two forms. Both hold the launcher's absolute path.

| Question | `CLAUDE_CODE_PROCESS_WRAPPER` | `processWrapper` |
|---|---|---|
| What is it? | A variable in a settings file's `env` block | A named, top-level settings key |
| Minimum version | v2.1.208 | v2.1.210 |
| On older versions | Ignored; all processes start unwrapped | Treated as an unknown key; no launcher, no error |
| Both are set | This value is used | This value yields |
| In project or local settings | Ignored, with a debug log warning | Never read |

**Pick the key** when your organization distributes settings as individual keys instead of an `env` block:

```json
{
  "processWrapper": "/opt/corp/launcher"
}
```

Delivered through remote managed settings, `processWrapper` shows up on the security approval dialog next to the other settings that run administrator-supplied executables.

**Pick the variable** when you deploy an `env` block, or when machines still run v2.1.208 or v2.1.209. If several sources define it, the managed settings value wins over `~/.claude/settings.json` and over a value exported in the shell, which stops users from substituting a launcher of their own.

**Neither form belongs in a repository.** `.claude/settings.json` and `.claude/settings.local.json` can't configure the launcher, since a committed file must not be able to place a binary in front of every Claude Code process on the machine.

An outdated install keeps running without the launcher, so confirm after either deployment that the running version applies it; `/status` and `claude daemon status` show the resolved launch command. On Windows the launcher isn't applied, because Windows doesn't support the `exec` it depends on.